**Q: I've built against plenty of REST APIs, so I assume Zoom's Quality Management list call is `/qm/evaluations`, plural, with the ID added on for a single record?**

The ID pattern is right, but the plural is wrong. In the Zoom Quality Management API both paths use the singular "evaluation":

```
GET /qm/evaluation
GET /qm/evaluation/{evaluationId}
```

The first lists evaluations and has the operation ID `Listevaluations`, written with a lowercase "e". The second shows one evaluation's detail and has the operation ID `EvaluationDetail`. Both appear under the Evaluations tag in quality-management.md, the Zoom plugin's reference file in Anthropic's knowledge-work-plugins repository. Other paths in this API are plural, including `/qm/interactions` and `/qm/automated_evaluations`.